**Telling a cut-short search from a finished one**

Lena writes a desktop front end for an agent that searches a large code repository. Users often type a follow-up while a search is still running, and her interface showed what came back as if the search had completed.

The Claude Agent SDK for TypeScript reports this case in the output of Grep and Glob, Claude's search tools. Version 0.3.354 added `stoppedByMessage` to Grep and Glob output for when a new message stops the search. The same version made `timedOut` also true for an interrupted search.

Lena now checks `stoppedByMessage` and labels those results "stopped by your message". She also rewords her old "search took too long" notice. From 0.3.354 on, a true `timedOut` can mean that the search was interrupted, so it no longer proves that the search ran out of time.